After changing where his organization's telemetry goes, a DevOps contractor named Wale refreshes a monitoring dashboard and waits to see whether anything shows up. He would rather have his Go deployment script check the setup directly as its last step.

The Anthropic Go SDK has a beta method for this: `client.Beta.Organization.TelemetryDestinations.Test`, which tests one telemetry destination. It accepts a `context.Context`, the `destinationID` and an `anthropic.BetaOrganizationTelemetryDestinationTestParams` body, and it sends POST /v1/organizations/telemetry_destinations/{destination_id}/test. What comes back is `*anthropic.BetaTelemetryDestinationTestResponse`, a response type of its own rather than the destination object, together with an error.

```go
var body anthropic.BetaOrganizationTelemetryDestinationTestParams
result, err := client.Beta.Organization.TelemetryDestinations.Test(ctx, destinationID, body)
if err != nil {
	return err
}
```